# Design Note: Where Broad Allow Rules Stop in Claude Code

An allow rule for a whole tool removes many prompts in Claude Code, but several checks sit outside its reach.

**Reading from another computer.** A network path is a UNC path on Windows (`\\server\share\file`) or a `/net` automount path on macOS and Linux. In v2.1.292 and later, an allow rule such as `Read` doesn't pre-approve a read from one by Claude's file-reading tools, and a PreToolUse hook answering `"allow"` doesn't skip the prompt. Auto mode sends the prompt to the user and keeps its classifier out of the decision. In `dontAsk` mode the read is denied. It can proceed without the prompt in `bypassPermissions` mode, and in interactive terminal sessions in plan mode where bypass permissions are available.

To avoid the prompt otherwise, make the share local. Windows users map it to a drive letter and pass the drive at launch, for example `claude --add-dir Z:\` in PowerShell. On macOS and Linux, mount the share at a local path such as a directory under `/mnt` or `/Volumes` and read from there.

**Paths that can't be pinned down.** Read, Edit, and Write refuse a path whose destination Claude Code can't determine, such as one with looping symlinks. After approval, the tool that opens the file verifies that the path still leads to the approved location.

**Sandboxed network access.** This `settings.json` lets Claude fetch without prompts while the sandbox allowlist stays as it was:

```json
{
  "permissions": {
    "allow": ["WebFetch"]
  }
}
```

A sandboxed `curl` to a host missing from that allowlist still prompts. In auto mode, Claude instead lists the host in the command's per-command allowed domains for the classifier to review.